**Preflight checklist: evidence to collect before an MCP tunnel install goes away**

Complete this list while the departing install of your Claude Enterprise MCP tunnel is still running. An install is one copy of the tunnel stack on a cluster or host.

**Certificate authority (CA) records**

- [ ] A CA fingerprint is printed and written down for every install of the tunnel. Stopped installs count, and so do installs that sit on the same cluster or host as another.
- [ ] Each fingerprint came from the right place: the install's own name and cluster context on Helm, or its own deployment directory on Docker Compose.
- [ ] Every added Docker Compose host is listed with each fingerprint of the first host whose certificate it uses, because an added host relies on that host's CA.
- [ ] Any install in the middle of a CA replacement has the old fingerprint, taken from your records, and whatever new one the command prints.
- [ ] A CA that is still served is on the list too, whether after a return to the old CA or by an install that prints nothing.

**Proof that another install carries traffic**

- [ ] A member of the organization has found the connector in their claude.ai connector settings, clicked **Connect** to sign in, and asked Claude to use one of its tools.
- [ ] The `mcp-proxy` log of an install that stays has a `request completed` line with the connector's hostname in `request_host`.
- [ ] That line's `status`, which is your MCP server's response, is `200` or `202` at the time of the request.

A `401` logged before sign-in is normal. A missing line or some other status for the call means you need to find where the request failed. Repeat the call until a remaining install shows success. The test may be skipped only when calls already fail on every install.